**Q: Uber plugin for Claude: can I ask about just one ride type?**

You can. The Uber plugin for Claude accepts requests for estimates on a specific product type, meaning a particular Uber ride option such as UberX, UberXL, Comfort or Black. The example phrase in the plugin's marketplace listing is "Book an Uber Black", which asks for the Black product by name. Although that phrase uses the word "book", the listing gives it as a way to request an estimate for that product type. The ride request itself is handed off to the official Uber app, where it is completed.